**Q: We never set `effort` in our requests. What level are we actually getting on the recent Claude models?**

That depends on the model you call, because the Claude API's default is set per model. Claude Opus 5.5, Claude Opus 5.6 and Claude Sonnet 5.6 default to `medium`. Claude Sonnet 5.5 is the outlier: its default is `high`, and its effort levels were recalibrated.

Watch the Sonnet upgrade in particular. A request with no effort setting runs at `high` on Claude Sonnet 5.5, and the same request runs at `medium` once you switch it to Claude Sonnet 5.6. If you want `high` after that move, set effort explicitly. Going from Claude Opus 5.5 to Claude Opus 5.6 leaves the default at `medium`.